**How does hostname matching work in a Claude Managed Agents `allowed_hosts` list? I swapped a bare domain for a wildcard and lost access to the original site.**

The two forms do not overlap, so the swap removed the host that the bare entry had covered.

| Entry | Matches `example.com` | Matches `www.example.com` |
| --- | --- | --- |
| `example.com` | Yes | No |
| `*.example.com` | No | Yes |

A bare hostname matches that exact host only. The wildcard form matches every subdomain but excludes the domain itself. Under `limited` networking, an agent that needs the domain and its subdomains needs both entries:

```json
{
  "networking": {
    "type": "limited",
    "allowed_hosts": ["example.com", "*.example.com"]
  }
}
```